**Should `pause_turn` handling be an `if` or a `while`? And could it spin forever?**

Use a loop with a ceiling. The Claude API returns `pause_turn` when it pauses the server-side loop that runs tools such as web search, and a continued turn is able to pause again. Inspect `stop_reason` on every response and stop continuing when a different value arrives. Limit the number of continuations as you would for any retry loop. In the Anthropic Python SDK, with an example cap of 5:

```python
client = anthropic.Anthropic()
tools = [{"type": "web_search_20250305", "name": "web_search", "max_uses": 10}]
messages = [{"role": "user", "content": "Search for news on fusion energy"}]

for _ in range(1 + 5):  # first request plus up to 5 continuations
    response = client.messages.create(
        model="claude-opus-5-6", max_tokens=4096, messages=messages, tools=tools
    )
    if response.stop_reason != "pause_turn":
        break
    messages.append({"role": "assistant", "content": response.content})
```